To tell a reader where a number came from, a trial-forecast report uses ordinary words such as "our estimate", not a tag like `[estimate]`, `[reported: …]` or `[derived: …]`. Slashes and arrows may not stand in for words either. Lines in which the writer audits itself ("Verified: …") are kept out, because misread checks take place in a verification pass that corrects or removes errors instead of leaving notes about them. Anthropic's clinical-trial-forecast skill groups these bans under machine shorthand in its report style guide.